call-me is an item included in the /call Me plugin from the Claude marketplace. It calls or texts the user's actual phone, whether an iPhone or an Android device, and it handles the replies that arrive from the /call-me app. Its description says to use it when the user says things such as "call me", "ring me", "phone me if something comes up" or "text my phone".